**Q: Why would a reviewer care where our GPUs are? And should I name the CRO that will test our binders in the declaration?**

On compute, Anthropic's Binder Gauntlet guide advises saying in the declared use case, your statement of intended work, where it runs (your own cloud tenant or on premises) and that the GPU steps are batch jobs there. According to the guide, this helps a reviewer understand why the traffic consists of long tool-driving sessions with job scripts going out and large result tables coming back. On the contract research organisation (CRO), you may say in the statement's results paragraph that one will express and assay the designs, but the guide says not to name it.